*In most tools I've used, "archive" just hides an item until I restore it. Does Claude Managed Agents work the same way for its resources?*

It does not. Archiving cannot be undone for any of these three resource types: sessions, agents and environments. An archived session becomes read-only and has no unarchive. An archived agent or environment is permanently archived as well, with one more consequence: new sessions can no longer reference it. Before you archive an agent or an environment, check whether any service or script still starts sessions with it, because that code will lose the ability to reference it. If you might need a resource again, leave it unarchived.